A cloud architect needs one release assistant to reach three different systems: the container cluster, the infrastructure code and the build pipelines. He wonders how a Claude Code plugin agent would divide that work. The example deployment-orchestrator agent in the sample `enterprise-devops` plugin, from the plugin-structure skill in Anthropic's plugin-dev plugin, uses three MCP servers, each with its own job:

- `kubernetes` deploys and manages containers.
- `terraform` provisions infrastructure.
- `github-actions` triggers deployment pipelines.

The agent file lists them under an MCP Integration heading. The same three names are keys in the sample's `.mcp.json` file, which defines how each server starts. The `terraform` entry, for instance, runs `python` with this argument:

```json
"args": ["${CLAUDE_PLUGIN_ROOT}/servers/terraform-mcp/main.py"]
```